"An unexpected tool was used" appears in the logs of a classic car club's insurance chat the day after a developer offered Claude a second helper, an event calendar lookup. The bot is based on Anthropic's example support chatbot (Anthropic Python SDK, `claude-opus-5-6`), whose dispatcher for client-side tool use recognizes one name.

`handle_tool_use(func_name, func_params)` receives the `name` and `input` of Claude's `tool_use` block, the request for the application to run a tool. For `get_quote`, it unpacks the arguments with `**` and formats the premium to two decimals. Any other name raises the exception.

```python
def handle_tool_use(self, func_name, func_params):
    if func_name == "get_quote":
        premium = get_quote(**func_params)
        return f"Quote generated: ${premium:.2f} per month"

    raise Exception("An unexpected tool was used")
```

A premium of 100 yields "Quote generated: $100.00 per month". The calendar lookup needs its own branch above the `raise`.